**What `ant auth status` tells you**

A dental-supply wholesaler's developer inherits a build machine from a colleague who has moved on. It generates catalog descriptions with Claude through the `ant` CLI, and nobody left notes on how it authenticates.

Running `ant auth status` prints the credential source that the CLI selected, which is one of five kinds:

- an API key environment variable
- an OAuth sign-in
- federation
- Google Cloud
- a profile

The output also names the active profile (the one that commands use when they don't name a profile), the workspace that the active token is scoped to, and the configuration directory paths. The `(active)` rows mark the credential source and workspace that won, so the new owner can see how the machine reaches the Claude API and where its settings live. The command only reports status. It isn't a health check, and its exit status shouldn't be scripted against.